A field ecologist is building a project that spans conservation work and community health, and every evaluation form she fills out seems to ask the wrong questions. She wonders whether she may propose her own yardstick.

Anthropic's bio-research plugin, in the knowledge-work-plugins repository, covers this in Skill 3, "Optimization Function Selection," part of its scientific-problem-selection skill. The skill offers three standard frameworks for judging impact: basic science, technology development and invention. Phase 4 accepts that these sometimes don't fit and lists four conditions for proposing an alternative or custom metric:

- the work addresses a specific underserved need;
- standard metrics miss its core value proposition;
- it sits in an emerging area without established norms;
- it crosses traditional boundaries.

Her project crosses traditional boundaries, and the usual measures miss its main value, so she has grounds to define a metric of her own.